**Gateway-managed Claude Code**, when it's on with **Interactive sign-in** and no identity provider, makes the gateway's own settings apply once a developer runs `/login` in Claude Code. From then on, neither the `hooks` nor the `statusLine` setting from the Enterprise Admin Console JSON applies. This holds on any computer.